# A waiting agent in a running thread

"The agent waits" and "the thread is idle" describe different things in Claude Managed Agents with async tools (beta, header `managed-agents-2026-04-01`). The agent starts scripts, which make tool calls, and it can be waiting while those scripts are busy.

Waiting begins after a response that only starts scripts or uses no tool at all. Output from a script ends the wait, as does a script finishing or a message arriving, and a call becoming an MCP Task can end it too. Two cases skip the wait entirely: a script fails to start, or the response that starts scripts is cut off. The message may be yours or may originate inside the session, as a subagent's reply, the primary thread's follow-up, or a notice that a workflow run ended.

Thread status follows the work. While the agent responds, a script computes or the server runs a call, the thread remains `running`, even if some other call needs your answer. The session as a whole goes idle only once no thread is `running`. These are the existing statuses; async tools bring no new status, stop reason or event type.

The stop reason explains an idle thread. With `requires_action`, a call needs your answer and nothing else can move without one, and `stop_reason.event_ids` names each call waiting at that instant. With `end_turn`, either you interrupted the agent or it is waiting with no open script and nothing unread. A stop such as the budget can also idle a thread.

Consider an agent that starts a long script and waits. The thread is `running` while the script computes. Your question arrives, the agent reads it, and the same turn continues, because a turn lasts until no script is open unless a stop ends it.